A **Connect to Claude** button helps people add your connector after they sign in to your product with Claude, a beta feature of Claude Platform. Signing in to your product doesn't add the connector to Claude. Place the button on the page that follows sign-in and link it to your listing URL, replacing `SLUG` with your listing's slug:

```text
https://claude.ai/directory/connectors/SLUG
```